**How to fill a trade-study matrix so that a reviewer can check it**

These steps follow the trade-study-report skill in the Claude for Manufacturing plugin, a reference implementation from Anthropic that is not actively maintained.

1. **Lay out the four parts.** List the criteria (cost, mass, manufacturability, lead time, stiffness, thermal performance and serviceability are typical), give each a weight, usually a percentage with the set summing to 100, and list the options. Options are the candidate designs, often variants from the `design-space-explore` skill. Scores then rate each option against each criterion.

2. **Cite every score.** The skill regards an uncited score as an assertion. For a value taken from the `design-space-explore` variant manifest, give the variant ID and the `properties` or `analysis_results` field. For a value taken from a simulation report or test data, name the document and the specific result within it.

3. **Mark the basis of each cell.** Write `analysis` for a result from simulation, test or the manifest's `analysis_results`, `estimate` for a number computed from model values by a stated formula with its inputs, and `judgment` for a person's rating. Count the three in the memo header.

4. **Bring the scores onto one comparable scale before weighting.** One criterion may carry an engineer's 1–5 rating, another raw units from a simulation, and a third a 1–10 score from a different reviewer on a prior study.

5. **Display the normalization.** Place the raw value, the scale it came from and the normalized value side by side. A reviewer checking the math needs both raw and normalized figures, because otherwise the weighted total cannot be verified even when it is correct.